**`workspace_id` at client creation**

`workspace_id` gives the workspace ID to the beta SDK client for Claude Models on Google Cloud (Anthropic managed) and overrides `ANTHROPIC_GOOGLE_CLOUD_WORKSPACE_ID`. Other languages spell it `workspaceId` (TypeScript, PHP), `WorkspaceID` (Go), `.workspaceId()` (Java), `.workspace_id()` (Rust) and `GoogleCloudClientOptions.WorkspaceId` (C#). If neither source is set, the client raises an error unless the base URL is set. Organization-level, user profile and `/v1/compliance/` routes need no workspace ID.

```python
from anthropic import AnthropicGoogleCloud

client = AnthropicGoogleCloud(workspace_id="wrkspc_01AbCdEf23GhIj")
```